The founder of a meal-planning app is drafting a grocery-list feature and worries that engineers will fold in recipe sharing and price comparison along the way. He wants the document itself to hold the line. The write-spec skill in Anthropic's product-management plugin recommends writing explicit non-goals in every spec and clearly separating "v1" from "v2". Non-goals are things stated as out of scope; the skill's PRD format calls for 3-5 of them, each with a brief rationale. It treats them as seriously as the aims: "Non-goals are as important as goals. They prevent scope creep during implementation." Scope creep here means a project expanding beyond what was agreed. His spec would list recipe sharing and price comparison as non-goals with a reason for each, and mark plainly which work is v1 and which waits for v2.